**Competing rewrites of a tool's input in Claude Code**

If two hooks both change the input of one tool call in Claude Code, their changes aren't combined, and there is no promise about which version the tool ends up running with. The safe design gives each tool's input at most one rewriting hook. This caution applies to `PreToolUse` hooks, and the field through which they rewrite input is `updatedInput`.